A small skincare seller wants a clip that looks like a customer filmed it on a phone. The first render has a soft tune playing under the speaker's voice and captions across the frame that nobody wrote.

The QuickDesign skill, in the anthropics/claude-plugins-community repository, describes exactly this in its reference file `no-music-no-subtitles.md`. According to the file, Seedance 2.0 reference-to-video (R2V) has two off-target defaults for UGC (user-generated content) videos. It layers a music track under the voiceover, and when a prompt contains quoted speech, it burns hallucinated subtitles into the pixels. The skill's authors say both defaults kill the authentic creator vibe.

The file says both go away with two short prompt lines:

```
No music score. No subtitles or on-screen text.
```